Reviewers at a furniture retailer read a saved Terraform plan before any change to the shop's assembly-help agent goes live. One pull request adds an API key to the `provider "anthropic"` block so that the configuration runs on any machine.

That change should be rejected. With the beta Anthropic Terraform provider (`anthropics/anthropic`) on the Claude API, keys and tokens stay out of the provider block, because a saved plan would hold them. The plan file passed to reviewers would then carry the credential. The block can remain free of secrets:

```hcl
variable "organization_id" {
  type = string
}

provider "anthropic" {
  organization_id = var.organization_id
}
```

Authentication comes from outside the block: `ant auth login` at a terminal, or in a pipeline a Workload Identity Federation profile selected with `ANTHROPIC_PROFILE`. An API key is for situations where neither of those works.